Priya maintains the learning calendar for a small engineering team, and a colleague has asked her to track down a talk he half remembers from an Anthropic event. He recalls that it was late in the afternoon, that it was about how quickly AI models are improving, and that it happened in California in the spring. She needs the title, the speaker and the date for her list.

The talk was "The capability curve," a session at Code w/ Claude 2026 San Francisco, which is Anthropic's developer conference. Alex Albert of Anthropic gave it on May 6, 2026, in San Francisco, USA. It ran for half an hour, from 05:35PM to 06:05PM. Priya's entry therefore reads: "The capability curve," Alex Albert (Anthropic), Code w/ Claude 2026 San Francisco, May 6, 2026, 05:35PM – 06:05PM.